A computer science student building a study-group app with Zoom video has all the pieces written but is unsure what should run first. At present her code connects to the call and only afterwards starts listening for events.

The Zoom plugin's preflight runbook for Video SDK React Native, kept in the anthropics/knowledge-work-plugins repository, sets this lifecycle order:

1. Initialize the SDK client/context and register event listeners.
2. Generate or fetch the session token from the backend.
3. Join the session and establish media streams.
4. Handle participant, media and control events during the active session.

Listener registration belongs in step 1, ahead of both the token and the join, so she should move it there. The runbook names a listener binding or ordering issue as one cause of stuck media state.